One configuration suddenly scores far below the rest in an eval for a Claude API application, and the team begins forming theories about model behavior. The better first move is to examine the eval, because the most surprising outcomes usually trace back to bugs in it and not to facts about the model. Chasing a difference that is not real can consume days. The routine prevention takes about an hour and comes before the results are trusted: an up-front audit of the eval.